`filename` on the Compliance API's `claude_file_exported` activity is deprecated and no longer populated. To get an exported file's name, take `claude_file_id` when the activity has one and resolve the name through the Compliance API files endpoint. That route does not cover every export: sandbox exports and desktop exports carry no file ID, so there is nothing to look up for them.